**Q: If I clear a server's OAuth state in the MCP Inspector, that's purely local, isn't it? And what control do I have over refresh tokens?**

By default it is not purely local. Three fields in the catalog entry govern this:

- `oauth.revokeOnClear` (default `true`) decides whether clearing the server's OAuth state also revokes the grant at the authorization server (RFC 7009). Set it to `false` to skip the revocation.
- `oauth.requestRefreshToken` (default `true`) decides whether the client declares the `refresh_token` grant when it registers.
- `oauth.scopeOnRefresh` (default `false`) decides whether a refresh-token request carries `scope`.

Each is written to the file only when it differs from its default: `false` for the first two, `true` for `oauth.scopeOnRefresh`.